**How should failed Claude API requests show up in my eval results, and how do I check that my runner handles them properly?**

The runner should mark the case as an error rather than grade it:

```
status: error    # correct
grade: 0         # wrong for an API failure
```

A zero grade says the app produced an answer and the answer was bad. With an API error there was no answer to assess, so a zero would drag the score down for reasons unrelated to output quality.

Don't rely on reading the error-handling code. Before the full paid run, deliberately induce an API error, let it travel through the runner, and inspect the row that gets written. It should carry `status: error`, not `grade: 0`.